The `/artifacts` delete confirmation in Claude Code got new keys in version 2.1.305. Pressing 1 or Enter keeps the artifact, pressing 2 deletes it, and Esc cancels the confirmation. The keys `y` and `n` no longer answer this prompt, so a user who wants to delete has to press 2.